A warehouse software team moved its stock-adjustment tools from Anthropic's MCP connector to a worker on its own network. During testing, a developer notices that the agent now changes stock counts without stopping to ask, which it used to do.

The defaults differ. In Claude Managed Agents (beta), the MCP toolset, for servers speaking the Model Context Protocol, defaults to the permission policy `always_ask`. Custom tools, which your own code runs, default to `always_allow`. An MCP tool wrapped as a custom tool takes the custom tool default.

The fix is to add a `permission_policy` to each wrapped tool's declaration. Java and PHP spell the field `permissionPolicy`, and C# and Go spell it `PermissionPolicy`. A declaration holding only `type`, `name`, `description` and `input_schema` sets no policy and stays at `always_allow`.